When an engagement ends, the claude-for-legal regulatory-legal plugin retires it by moving its folder:

```
matters/<slug>/ → matters/_archived/<slug>/
```

Claude first checks that the matter folder is there and adds a dated "Closed" entry to the matter's event log, `history.md`. Should the retired matter happen to be the one currently active, Claude also resets the `Active matter:` line in the practice-level CLAUDE.md to `none — practice-level context only`. These steps belong to the `close` subcommand of the matter-workspace skill, run as `/regulatory-legal:matter-workspace close <slug>`.